**What is Charts in Solve Intelligence?**

Charts is Solve Intelligence's litigation tool. It builds claim charts, the tables that map each element of a patent claim against earlier inventions or products, for three kinds of work: invalidity, infringement and freedom-to-operate. The references can come from either direction, since attorneys may upload them or Claude may find them. In both cases a first-pass chart is returned in minutes, according to Anthropic's case study on the company. Each conclusion in the chart is tied to its source by a clickable citation, which lets the attorney check the reasoning rather than redo it.